An assistant answer built on web search results can appear in a local session transcript with its text present, no source citations, and `truncated: true` on the `text` block. This is how the Compliance API's messages endpoint for local sessions (those on users' machines, for Claude Enterprise organizations) treats cited text. The words are returned, while the part left out is the block's citation metadata.